**Briefing: the Learning Output Style plugin for Claude Code**

*What it is.* Learning Output Style is a plugin for Claude Code, listed in the plugin marketplace on claude.com. The listing summarizes it in one line: "Interactive learning mode that requests meaningful code contributions at decision points (mimics the unshipped Learning output style)". The parenthesis explains the name. The plugin imitates a Learning output style that the listing calls unshipped.

*What it changes.* The plugin activates a learning mode, a way of working in which the user writes part of the code. Claude does not supply a complete solution in this mode. It pauses when the work reaches a meaningful decision point and asks the user to contribute 5-10 lines of code. The listing presents this as turning Claude Code sessions into interactive learning experiences.

*How it starts.* After installation, the plugin activates automatically at session start. The user has no slash command to type and no special invocation to remember. Coding tasks proceed as usual, and Claude stops at strategic points to request input. The listing's advice on use is to "just start coding and learn by doing."

*Install count.* The claude.com marketplace listing for Learning Output Style showed 42,241 installs.